Who has to approve a cease-and-desist letter, whether it must be escalated, and where any parallel path for marketplace conduct stands are all shown to the user before the draft appears. The approver's name or role comes from the C&D row of the practice profile's approval matrix. Automatic escalations are listed when the matter triggers them, for instance because it involves a customer, a bigger counterparty or a patent, or could attract press. The parallel-path status reads filed, queued, declined or not applicable. These fields fill the lower part of the pre-delivery gate in the `cease-desist` skill of Anthropic's ip-legal plugin (claude-for-legal repository).